The authorization-patterns reference in the Zoom plugin, a partner-built Claude plugin in Anthropic's knowledge-work-plugins GitHub repository, lists six best practices for authorization logic. They are validate upfront, fail fast, graceful degradation, audit logging, principle of least privilege, and token caching. These practices apply to the backend that a developer writes for a Zoom integration. The reference notes that its patterns are examples for the developer's own application and are not Zoom's internal authorization mechanisms.